Does Ruby have the Agent SDK? Not yet. What Ruby developers do have is the Anthropic Ruby SDK for the Claude API, which includes a tool runner in beta. Someone searching for that runner on `client.messages` should look one level over, in the beta namespace, where the call is written `client.beta.messages.tool_runner()`.